A developer who wants to handle GitHub work while staying in the development environment can do so from Claude Code. Repositories, issues, pull requests and workflows can each be managed there, with no need to step away from the place where the code is being written. The tool that makes this possible is the GitHub plugin, found in the Claude plugin marketplace.